When a retailer redesigns its site, a price-monitoring company's agent repairs the broken scraper. Nearly every repair is inexpensive, yet an occasional one loops for hours. The developer's current safeguard is checking the bill each morning.

Agent loops with a few very costly runs call for two controls on the Claude Platform, used together. A Claude Managed Agents session budget limits spending on a session. Its amount is in cents, so "500" is $5. A session budget is a tradeoff lever, meaning it exchanges some intelligence for cost, so the amount should leave room for normal repairs.

The second control is a workspace spend limit. It serves as the backstop for both kinds of cost lever: the free wins such as prompt caching, and the tradeoffs such as model choice and effort. The developer sets the budget for sessions and the spend limit on the workspace.